Signing in with a Claude account carries a person's existing Claude setup into Google Docs, Sheets, and Slides. The models, connectors, and skills that the person uses in Claude are then available in the sidebar next to the file. That sidebar is provided by Claude for Google Workspace, Anthropic's add-on that was in public beta as of October 6, 2026.